Planning for lost access is part of building with Sign in with Claude (beta): every account in your app should have another way to log in. Some people in Claude Enterprise organizations can't sign in with Claude, including people who originally signed up for your app that way. Deleted Claude accounts are a second cause. Anthropic sends your app no notification when a user deletes their Claude account, and from then on that person can't use Claude to sign in. What happens to their account in your product is your decision.